`docket-watcher` is a Claude Managed Agent template in Anthropic's anthropics/claude-for-legal GitHub repository. It is a cookbook for `POST /v1/agents`, and the agent it deploys monitors court dockets for the matters in an active litigation portfolio. The template and the `docket-watcher` agent in the litigation-legal Claude Code plugin are built from the same source. Its README calls it a starting point that will not work in production until the deploying team has adapted it.